**Why are `mcpInstructions` and `categories[].id` missing from my `getContextUsage()` result? I'm on an SDK release older than v0.3.304.**

Your version is the reason. In the TypeScript Agent SDK, several fields of `SDKControlGetContextUsageResponse`, the type that `getContextUsage()` returns, require Agent SDK v0.3.304 or later:

* `categories[].id`, the identifier on each category row
* `mcpInstructions`, an array of `{ serverName, tokens }` entries
* `pluginId` and `path` on `agents` entries
* `pluginId` and `path` on `skills.skillFrontmatter` entries

All of these are declared optional in the type, so handle their absence even after upgrading `@anthropic-ai/claude-agent-sdk`. For example, `pluginId` is absent for an entry that doesn't come from a plugin, and `path` is absent when no file defines the entry.